`None`, `2000`, `True`, and `False` are the four option values that the sample Python webhook handler for self-hosted Claude Managed Agents workers (beta) uses to drain its queue. In order, they belong to `block_ms`, `reclaim_older_than_ms`, `drain`, and `auto_stop`. The handler supplies them after a `session.status_run_started` event arrives, as keyword arguments to the asynchronous iterator returned by `client.beta.environments.work.poller()`:

```python
async for work in client.beta.environments.work.poller(
    environment_id=environment_id, environment_key=environment_key,
    block_ms=None, reclaim_older_than_ms=2000, drain=True, auto_stop=False,
):
    ...  # pass each item to handle_item()
```